The standing instructions for an airline's trip-planning assistant run to many pages of fare rules, tone notes, and route details. Near the top is a request to keep answers brief. The developer, running Claude Opus 5, wants to reinforce that request without restructuring the whole thing.

In a long system prompt for Claude Opus 5, the conciseness instruction should be paired with a short reminder near the end of the prompt. The main instruction, such as "Keep responses focused, brief, and concise," stays in place, and the developer adds this close to the bottom:

```text
<tone_preference>
Keep outputs reasonably concise.
</tone_preference>
```

Explicit prompting matters here because Claude Opus 5's default user-facing responses run longer than those of prior Opus models.